A colleague at another company showed Priya, an administrator at a design studio, how she types usage questions to Claude and gets charts back. Priya looks for the same tab in her own account and can't find it. The feature is analytics chat, normally reached by clicking your name in the lower-left corner, selecting "Analytics" and opening the "Analytics Chat" tab. When that tab is missing, there are two things to confirm: that the organization is on the Enterprise plan, and that the account has access to the analytics dashboard. Seeing the All activity view under Analytics is the sign of access. An admin who meets both conditions and still doesn't see the tab should contact their Anthropic account team.